Priya maintains infrastructure for a logistics firm and wants her deployment summary to show how hard an agent works on each inference call. She expected a single word and found an object.

She is reading the agent with `anthropic_beta_bedrock_agent`, the data source in the public-beta Anthropic Terraform provider that retrieves a Managed Agents agent on Amazon Bedrock. There, `model.effort` is not a plain string. It is a nested read-only object with five attributes: `low`, `medium`, `high`, `xhigh` and `max`. The documentation lists no fields inside any of the five, so there is nothing deeper to reference. Effort is always present, because it is resolved to the per-model default at save time when none was supplied.

```hcl
data "anthropic_beta_bedrock_agent" "dispatch" {
  agent_id = var.agent_id
}

output "effort" {
  value = data.anthropic_beta_bedrock_agent.dispatch.model.effort
}
```